A backend developer works on a server that already has an IAM role, and his team uses Claude through AWS. He expects to write request-signing code before he can list models from the shell.

He doesn't need to. The `ant` CLI, the official Claude Platform command-line tool, works with Claude Platform on AWS once it knows the region and workspace:

```sh
export AWS_REGION=us-east-1
export ANTHROPIC_AWS_WORKSPACE_ID=wrkspc_...
ant models list
```

The flags `--aws-region` and `--aws-workspace-id` supply the same settings. Requests then travel through the Claude Platform on AWS gateway, signed with his AWS credentials. The CLI uses anything that the AWS default credential chain finds, including `AWS_PROFILE`, environment keys and an IAM role. When no region flag is given, `ant` takes the region from `AWS_REGION` and falls back to `AWS_DEFAULT_REGION`.